The earnings-analysis skill, which writes quarterly earnings update reports and lives in Anthropic's anthropics/financial-services repository, flags a common mistake in its Data Collection phase. In the skill's words, the mistake is "Using outdated earnings calls from training data instead of searching for the latest." Its requirements tell Claude to search for the latest earnings and not to rely on training data.